The numbers on Helen's dashboard look too low. She administers Claude Code for a platform group and estimates spending on delegated work by adding up one token figure from each finished task.

Her script is a `PostToolUse` hook, which Claude Code runs after a tool call, matched on `Agent`, the tool that spawns a subagent. The figure she sums is `totalTokens` in `tool_response`. It combines input, output, and cache tokens, but only for the subagent's final API request, not the whole run. The `usage` object has the same limit: it breaks that last request into `input_tokens`, `output_tokens`, `cache_creation_input_tokens`, and `cache_read_input_tokens`.

For token and cost rollups across subagents, Helen should switch to Claude Code's token and cost counters and filter them to `query_source` `"subagent"`.